A risk officer at an insurance broker is preparing a quarterly dashboard. Two cells remain empty: how well the company handles break-ins, and how far along it is in updating its encryption.

Michael Moore, Anthropic's Cybersecurity Lead, offers a metric for both in his December 18, 2026 article "Seven security projects for defenders to start now." For incident response, he suggests the time from first alert to containment in the team's last real incident or live exercise, so a company without a recent incident can measure a live exercise. Speed matters here because Moore warns that a low-severity alert can become a serious incident before anyone has opened the ticket. For post-quantum cryptography (PQC), he suggests the share of systems covered by a cryptographic inventory, the record of where cryptography is used. That inventory is where he says the migration starts.